Claude Haiku 5.5 is available on five platforms, according to Anthropic's announcement in the Claude changelog. They are the Claude API, Claude Platform on AWS, Claude in Amazon Bedrock, Claude on Google Cloud and Claude in Microsoft Foundry. Anthropic lists Claude Platform on AWS and Claude in Amazon Bedrock as separate entries, so the model can be used through either one.